**Why the turn ended despite the block**

A technical editor has a script that rejects Claude Code's summary until it meets her style checklist. During one session the script rejected draft after draft, and then the turn ended anyway with the checklist unmet. She suspected a bug in the script.

The script is a `Stop` hook, a handler that runs when the main Claude Code agent finishes responding and can keep it working. Claude Code caps consecutive continuations at 8. After stop hooks have continued the turn eight times in a row, Claude Code overrides the next block and ends the turn.

The count resets each time Claude calls a tool. Her session hit the cap because Claude kept rewriting text without calling any tool. To allow more consecutive rounds, she sets `CLAUDE_CODE_STOP_HOOK_BLOCK_CAP`, which raises the cap.